Developers who supply Claude Code credentials through `ANTHROPIC_API_KEY`, `ANTHROPIC_AUTH_TOKEN`, or `apiKeyHelper` are blocked by the settings `forceLoginOrgUUID` and `forceLoginMethod`. When those developers belong to Enterprise Admin Console organizations whose settings the managed machine should accept, an administrator takes both keys out and lists the organizations' UUIDs in `allowedAdminConsoleOrgUUIDs`. That managed key works on Claude Code v2.1.336 or later, and it places no limit on claude.ai or Claude Console logins.